**Q: I'm pretty new to engineering and keep seeing this acronym. What does the "DRI" in the claude.com webinar "DRI-ing Your Career" stand for, and what is the talk about?**

DRI stands for Directly Responsible Individual, and the webinar applies that role to a person's own career. According to its description, the October 13, 2026 session covers three themes. The first is the power a person actually has to shape their career. The second is how to build oneself when no one is offering to do so. The third is becoming coachable enough to grow from the hard moments. The session is part of the "Guest Lecture: Leadership in Engineering" series, and the views in it belong to its speakers, Jean Hsu and Cate Huston, not to Anthropic.